Turning on HD video or a mirror effect in the Zoom Video SDK for Windows means calling `enableHDVideo()` or `enableMirrorEffect()` through `getVideoSettingHelper()`, which also offers `setVideoQualityPreference()`. Audio options such as `enableAutoAdjustMicVolume()`, `enableStereoAudio()` and `setEchoCancellationLevel()` come from `getAudioSettingHelper()`. Mic and speaker checks like `startMicTest()`, `startSpeakerTest()` and `playMicTest()` come from `GetAudioDeviceTestHelper()`, and `getShareSettingHelper()` supplies `enableGreenBorderWhenSharing()` and `setShareScreenSetting()`. The Zoom plugin's guide in knowledge-work-plugins calls these four the Level 1 settings helpers.